**Q: I'm building on Zoom's Auto Dialer with Claude. Is there a list of the endpoints somewhere in the Zoom plugin?**

Yes. The Zoom plugin, a partner-built Claude plugin for planning, building and debugging Zoom integrations, lives in the GitHub repository anthropics/knowledge-work-plugins. Its rest-api skill includes a reference file for this product area:

```
partner-built/zoom-plugin/skills/rest-api/references/auto-dialer.md
```

That file calls itself the authoritative endpoint inventory for the Zoom Auto Dialer API, and it mirrors the official Zoom API Hub OpenAPI document for Auto Dialer. For each operation it lists the HTTP method, the endpoint path, a short summary and the operation ID, grouped by tag.